**Q: I've made board decks with Claude for a while. Now I want a version for our own team, both staff and volunteers. What changes?**

The emphasis moves to program performance and participant feedback, which is what staff and volunteers respond to. Your board decks serve people who want financial health and risk indicators, so reusing them unchanged would put another group's priorities first.

Name staff and volunteers as the primary audience in your prompt to Claude and ask it to highlight how each program is performing and what participants are saying. Do this before finalizing the visualizations, since context about the audience shapes both their complexity and their emphasis.